**In the plugin-dev guide, "batch operations" means calling one MCP tool repeatedly over a list, correct?**

Correct. The MCP (Model Context Protocol) tool-usage reference in the plugin-dev toolkit for Claude Code describes the batch operations pattern as multiple calls with the same tool:

```markdown
Steps:
1. Get list of items to process
2. For each item:
   - Call mcp__plugin_api_server__update_item
   - Track success/failure
3. Report results summary
```

The command or agent begins by obtaining the items. It then calls the same tool, `mcp__plugin_api_server__update_item` in the example, once per item and records whether each call succeeded or failed. When the list is finished, it reports a summary of the results.